**A relaunch setting that Claude Desktop ignored**

A school district's IT technician put a number of hours for enforced relaunches into the device management profile. Machines on Claude Desktop v1.40609.0 ignored it and produced a warning.

That was the expected behavior. In v1.40609.0 (2026-08-27), the integer `relaunchEnforcementHours` was read only from served configuration, meaning configuration delivered by a bootstrap URL, at `bootstrap.relaunchEnforcementHours`. A value in a local configuration file or in device management was ignored with a warning.

Release v1.46388.1 (2026-09-04) allowed the key from device management under the same flat name and moved the nested path:

```json
{
  "lifecycle": {
    "relaunchEnforcementHours": 24
  }
}
```

The move was a breaking change. v1.46388.1 no longer read the `bootstrap` path, and earlier releases do not read the `lifecycle` path. The default also changed from 1 hour to 24.